**Worked example: tracking a brand in AI answers with the AI Search & SERP plugin**

Suppose an analyst wants to know how often a brand is mentioned or cited in AI search answers in two countries. The AI Search & SERP plugin by Automations.app, listed on the Claude marketplace, has three skills whose descriptions fit parts of this job. The order below is the example's own, since the plugin's skills are independent.

**Step 1: fix the queries.** The analyst starts with `ai-search-query-panel`, which designs a query panel, a set of queries used for tracking. The panel is versioned and reproducible. It spans search intents and tracks AI answer presence, citations and traditional observations of the SERP, the search engine results page.

**Step 2: plan the conditions.** Because two countries are involved, the analyst turns to `ai-search-localized-observation`. This skill plans search or AI-answer observations that are controlled and repeated across geography, language, device and personalization settings, and it respects access limitations in doing so.

**Step 3: measure the brand.** Once observations exist, the analyst declares which of them form the observation set and uses `ai-brand-citation-visibility`. The skill measures distinct brand mentions and citations in that declared set of AI answers. Its description names four things that go with the measurement:

- transparent denominators, the totals that counts are expressed against
- aliases, the other names a brand goes by
- deduplication, the removal of repeats
- missing data

The first two skills design and plan, while the third measures, and its measurement refers to the declared observation set.